Claude Managed Agents (beta) is not eligible for zero data retention (ZDR). One exception applies: self-hosted Managed Agents, where you run the whole service yourself, under Legacy ZDR. Sessions in Managed Agents are stateful resources, and the transcript of a session persists until you delete it.